**Q: Hi! I want to try Anthropic's Agent SDK demos this weekend. Someone told me I have to install Bun or nothing will work. Is that right, and what else do I need?**

Bun is one option, but not the only one. The demos in `anthropics/claude-agent-sdk-demos` have two prerequisites:

- A runtime: either Bun (from bun.sh) or Node.js 18+.
- An Anthropic API key, which you can get at console.anthropic.com.

If your machine already has Node.js 18 or later, the runtime requirement is met. Each Claude Agent SDK demo also has dedicated setup instructions in its own directory, so check those for the one you choose. Trying them locally is the intended use, as they shouldn't be deployed to production or used at scale.